**Making a force-enabled plugin's hook harder to change**

Developers can edit a force-enabled Claude Code plugin's hook when the plugin runs from their `~/.claude/plugins` copy. One fix is relocation: define the hook in the same managed settings that set `allowManagedHooksOnly`. Editing it then takes as much access as editing those settings, which someone with admin rights on the machine still has. The script that a hook calls needs protection too. On every machine, it belongs in a directory writable only by an administrator, and the same restriction must hold for that directory's parents.